**Claude Mobile apps**

The Claude Mobile apps are the versions of Anthropic's Claude made for mobile devices. They are offered on two platforms, iOS and Android, and their purpose is to let a person take Claude with them. The iOS version is called Claude for iOS, and the Android version is called Claude for Android. In the Claude Help Center, the mobile apps have their own collection of articles, divided into General, Claude for iOS and Claude for Android.